**A subagent finished an hour ago and I'd like a timeline of what it did. How do I fetch its past events with Python in Claude Managed Agents?**

List them. Claude Managed Agents (beta) gives each agent in a multiagent session its own session thread, and listing that thread's events pulls the complete history. Iterate over the result of the list call, passing the thread ID and the session ID:

```python
for event in client.beta.sessions.threads.events.list(
    thread.id,
    session_id=session.id,
):
    print(f"[{event.type}] {event.processed_at}")
```

Each printed line shows an event's `type` and its `processed_at` value. Opening the thread's stream wouldn't help here, since a thread's stream doesn't replay earlier events.